When a browser toolset member call in the Claude API's beta Messages endpoint opens a tab that remains open at the end, the `browser_state` block marks it as newly created using just its `tab_id`. Title and URL are kept on the matching entry in `tabs`, which has to include that identifier. The marker is a creation delta of the tab inventory, not an event log. If the call failed, no marker is sent later; the tab just shows up in the following result's `tabs` list. This state change is `BetaBrowserStateChangeTabOpened`, with `type: "tab_opened"`.